**Q: If I run the riv2025-long-horizon-coding-agent-demo agent on my laptop, it still picks up GitHub issues through AgentCore like the cloud version, doesn't it?**

It does not. Local mode in Anthropic's archived riv2025-long-horizon-coding-agent-demo has no GitHub integration and no AWS Bedrock AgentCore; it runs the Claude SDK directly. To start it, install the Python dependencies and then use either the `make` target or the Python script, naming the project to build (`canopy` is the demo project):

```bash
# Install Python dependencies
pip install -r requirements.txt

# Run agent locally against a project
make launch-local PROJECT_NAME=canopy

# Or run directly
python claude_code.py --project canopy
```